A guesthouse owner tells her back-office assistant that she prefers to review rate changes on Mondays. Later the assistant reads a guest review and a week of booking numbers. She asks her developer which of these it will remember.

Her assistant runs on the reference merchant agent in Anthropic's anthropics/commerce-agents repository, where an extraction prompt in `merchant_agent/memory.py` sets what may enter memory. That prompt admits what the operator stated about running the operation, so her Monday preference qualifies. It excludes anything from listings, reviews, buyer messages or metrics, which rules out the review and the booking numbers. It also excludes anything about an identifiable customer, so a remark she makes about one named guest stays out even though she said it herself.